A senior reviewer has just sent back a draft that analyzed last spring's results as though they were new. She wants a list of the ways this error happens so that she can check for them in future drafts.

The workflow of the earnings-analysis skill, from the earnings-reviewer plugin in Anthropic's anthropics/financial-services repository, lists five common mistakes in finding the latest earnings. They are using earnings data from training without searching, assuming a quarter such as "Q3 2024" is the latest based on expectations, grabbing the first release found without checking its date, not comparing the release date to today's date, and proceeding when the release is 4+ months old.

Its correct approach is to check today's date first, search explicitly for "latest" or "most recent," read the actual release date, confirm it is within 3 months, and search again with different terms if unsure.